Walter has low vision and works with macOS Zoom turned up high, so he sees only a small part of the terminal at once. In Claude Code he keeps losing his place, and he drags the zoomed view around by hand to find where he is typing or which menu row is selected.

Claude Code has an option for screen magnifiers, separate from its screen reader mode. Setting the `CLAUDE_CODE_ACCESSIBILITY` environment variable to `1` gives a terminal cursor that stays visible for magnifiers such as macOS Zoom:

```bash
export CLAUDE_CODE_ACCESSIBILITY=1
claude
```

The cursor follows the input caret, which is the spot where typed text goes. It also follows the highlighted row in menus and panels such as `/config` and `/plugin`. Because Walter reads with a magnifier rather than speech, he leaves screen reader mode off.